A ten-minute video render started twice for a real-estate tour generator, because the client's connection blipped halfway through and the developer's code relaunched every unfinished job.

Anthropic's Python reference loop for Claude Managed Agents (Python 3.11+, `anthropic` 2.19.0+) avoids that by forgetting what it read from events while remembering what it is running. After each reconnect it wipes seen IDs, calls, states and the done flag, then replays the complete history before touching any task:

```python
seen.clear()
calls.clear()
states.clear()
done = False
async for event in sessions.events.list(session.id):
    track(event)
update_tasks(group)
```

`track` rebuilds state from each event. The `tasks` table, keyed by step and call ID, is never cleared here, so `update_tasks` leaves a render or an approval prompt running if its step still applies, and cancels those that no longer do. A process crash is different: a tool that was running when the process died runs again, so tools should be safe to repeat.